**Can a Claude Admin promote someone to Admin?**

*I manage membership as an Admin in our Claude organization, so I assumed I could also change people's roles and bring in another Admin. Am I missing a setting?*

There's no hidden setting; the Admin role stops short of that. On Claude Team and Enterprise plans, Admins can invite and remove regular members, but inviting or removing Admins and Owners is limited to Owners and the Primary Owner. Modifying roles is restricted to the same two roles. To add a second Admin, or to change an existing member from User to Admin, ask an Owner or the Primary Owner to make the change. You can keep handling ordinary invitations, removals and cancelled invitations yourself.